A marketing analyst wrote a skill that summarizes campaign numbers and finishes by publishing the summary as an artifact. He packaged it in a Claude Code plugin and wants an automated check that the publishing step succeeds.

`claude plugin eval` (Claude Code v2.1.269 or later) can test the skill, but not that last step. The Artifact tool is off in eval runs, so a skill that publishes an artifact can be graded only on what it produces before publishing.

He should aim his graders, the pass/fail checks attached to each test case, at the earlier work. A regex over the reply can look for an expected figure, a tool check can confirm that a particular tool was called, and a rubric judged by a second model can assess the reply. A grader that expects a published artifact has nothing to check in these runs.